Keywords outside JSON Schema, such as OpenAPI's `nullable`, are mostly accepted in structured outputs schemas by Claude Mythos Preview and models numbered 5.5 or lower. "Mostly" is the extent of it: these models accept most such keywords, not necessarily all. Developers shouldn't rely on them, because models later than Claude 5.5 return an error for these keywords.